**The manual step after a scripted attach**

Everything in a florist-ordering assistant's setup is scripted, and Noor would like to call the job finished once her request to attach the company's bucket succeeds. One check still happens in a browser.

With Enterprise Frontier Safeguards (EFS, in beta), Anthropic Human Review is off and reviewing Safety Cases is your own team's job. After an Admin API attach that sets `inference_data_privacy.human_review` to type `disabled`, turning the review off can take up to 2 hours.

Noor opens the Workspaces page in the Claude Console and looks at the workspace's side panel. **Case review by** must read **My organization**. If it doesn't, she contacts her Anthropic account team before she sends real traffic to that workspace.